Planning a binder design run is best done from a measurement: run a small first batch, time it and plan from that result. The reason is that run times shift with the tool, its build, the GPU and the sequence lengths. Rough figures exist for one reference case, about thirty designs chosen from a few hundred 50–120-residue candidates against one domain on a single data-centre GPU of 40 GB or more, and they are orders of magnitude only. Both the figures and the advice appear in binder-gauntlet's step catalogue in Anthropic's `life-sciences` repository.